**Q: Requests rejected after my app edits an earlier message in a Claude conversation that has thinking blocks. Expected? Any alternative?**

Expected, wherever the preserved-thinking check is enforced. The check ties each thinking block to the conversation that produced it, and an invalid edit to `system`, `tools` or earlier messages gets the Claude API request rejected by default.

The alternative is opt-in: you can ask the API to drop the failing thinking blocks instead. Both the request field for this and the response's list of dropped blocks need a beta header. Dropped blocks are unbilled, though the model may think again to rebuild them.

Which models are checked, and what a failed check does, change with releases, so avoid hard-coding either assumption. Anthropic's Preserved thinking page gives the current behavior, the field and the header.